Once an hour, business development reps at Anthropic get drafted replies for each email thread awaiting their answer, and the rep still reads, edits and sends each one. The drafts come from Claude scanning the rep's inbox. Of the workflows resting on the team's sales knowledge base of common questions and best answers, John Albert named this one the heaviest in his article of August 7, 2026. It is the team's inbox skill.